**Flashcards in the claude-for-legal law-student plugin: how do they work?**

Run `/law-student:flashcards [subject]`. This skill in Anthropic's Law Student Plugin does two jobs: it generates flashcards for a subject, and it drills you on them. Cards are organized using Leitner-style buckets and kept as per-subject markdown. The skill also has a `--session <n>` mode. Like everything else the plugin produces, flashcards are meant as a study scaffold and not as model answers, and citations in the plugin's study materials are tagged for verification.